# Questions and Answers: Sessions, Memory and Checking Work in Claude Code

**Can I explore an alternative starting from a session I already have?**
Yes, by forking, which branches off an existing session. While in the session, enter `/branch`. If you are at the command line instead, supply the session's ID:

```
claude --resume <session-id> --fork-session
```

**How do dependencies get installed in a cloud session?**
Add a setup script. This option exists in Claude Code cloud sessions and in Claude Desktop, and the script runs before each new cloud session begins. Installing dependencies, configuring settings and setting environment variables are all jobs it can do.

**I edited my setup script and resumed a cloud session. Why did nothing change?**
The script does not run on resume. It executes only ahead of a new cloud session, so start a new one to have it run.

**Which features handle memory?**
Four are worth knowing: the `CLAUDE.md` file, the `/memory` command, the `/dream` command, and mentioning `@claude` in pull requests.

**How can Claude check what it produced?**
Giving Claude a way to test its own output is called verification, and the Claude Code team names it the one practice to adopt if you adopt only one. The key tools are the Chrome extension, the Desktop app and `/simplify`, a bundled skill that ships with the CLI.

**What if one of these commands does not appear for me?**
`/help` shows what your session really supports.